**Reading and updating engagement notes in Zoom Contact Center**

Updating a note through the Zoom Contact Center API needs both an engagement ID and a note ID: PATCH on `/contact_center/engagements/{engagementId}/notes/{noteId}` is `noteUpdate`, and GET on that path is `getNote`. One engagement's notes come from `GET /contact_center/engagements/{engagementId}/notes` (`engagementNotes`), while `GET /contact_center/engagements/notes` lists notes with no engagement in the path (`notes`). Creating and deleting notes are absent from this set as the Zoom plugin's inventory records it. The four operations form the Notes tag.